## Troubleshooting: `plugins.i.source: Invalid input` in a Claude Code marketplace

**Symptom.** You run `claude plugin validate <path>` on a Claude Code plugin marketplace and get the error `plugins.i.source: Invalid input`, where `i` identifies an entry in the `plugins` array of `marketplace.json`.

**Meaning.** Each plugin entry has a `source`, which tells Claude Code where to fetch that plugin. The validator compares this value with the plugin source types it knows. `Invalid input` says that none of them matched. The message doesn't name the field at fault, so work through the causes below.

**Checks**

1. **Is the type supported?** A `source` type that isn't one of the plugin source types matches nothing. Check the spelling of the type name first.
2. **Are the required fields present and of the right type?** A recognized type still fails when a field it needs is absent or holds the wrong kind of value. A `github` source with no `repo` is one such case.
3. **Does an `npm` package value contain `..`?** For an `npm` source, two consecutive dots in `package` produce the same `Invalid input` error.
4. **Which Claude Code version ran the validation?** Before v2.1.285, a relative path written without its leading `./` also printed `Invalid input`. If you're on one of those earlier versions and the entry's `source` is a path, check how the path begins. From v2.1.285, that mistake gets its own message, `Invalid string: must start with "./"`, so it no longer hides behind the generic one.

**After the fix.** Run `claude plugin validate <path>` again and confirm that the entry no longer reports the error.